Days can disappear into explaining why one model or prompt scored strangely on a Claude API eval, only for the cause to be a bug in the eval. In practice that is how the most surprising results usually end: the difference was a phantom and said nothing about the model. About an hour of work beforehand routinely prevents the loss, and that hour is the up-front eval audit.